**My CLI tool grabs whatever port is free at launch. How do I set up the callback for signing in with Claude when I can't know the port ahead of time?**

Register a wildcard port. Signing in with Claude (beta) lets desktop and CLI apps receive the callback on `localhost`, `127.0.0.1` or `[::1]`, and this holds for either client type. To accept any port, put an asterisk in the port position of the redirect URI that you register:

```
http://localhost:*/callback
```

At run time, the asterisk gives way to the actual number. If your tool ends up listening on port 8123, for instance, the value you send in `redirect_uri` is `http://localhost:8123/callback`.